Anyone who has written several tool-using Claude API agents by hand has typed the same cycle each time: send a request, look at `stop_reason`, execute the tools, add their results to the conversation, go around again. That cycle can be left to the SDK. The developer supplies tools as functions in a list and collects the last message when the work is finished, which in Python is done with `.until_done()`. The feature is the tool runner, found under the client's `beta` namespace:

```python
final_message = client.beta.messages.tool_runner(
    model="claude-opus-5-6",
    max_tokens=1024,
    tools=tools,  # a list of functions decorated with @beta_tool
    messages=messages,
).until_done()
```